**The required boundary sentence in `custom-connector`**

The `custom-connector` skill of Anthropic's Claude for Manufacturing plugin obliges Claude to include one fixed sentence in two kinds of reply: every refusal of write scope, and every answer to a "build us the connector" request. The sentence is: "A Claude skill produces artifacts; it does not stand up or host infrastructure." What the skill hands over is the wrapper, the view definition, the Zap specification or the export specification. Deployment is done by an engineer, a DBA (database administrator) or IT.